**`client.beta.organization.service_accounts` (Anthropic Python SDK, beta)**

`client.beta.organization.service_accounts` manages service accounts at /v1/organizations/service_accounts. It provides `create(**params)`, `retrieve(service_account_id)`, `update(service_account_id, **params)`, `list(**params)` and `archive(service_account_id)`. `update` is a POST request, and `archive` sends POST /v1/organizations/service_accounts/{service_account_id}/archive. `list` returns `SyncPageCursor[BetaServiceAccount]`, and the other four return a `BetaServiceAccount`. This beta resource has no `delete` method.

```python
# client is an Anthropic Python SDK client; params holds the request parameters
account = client.beta.organization.service_accounts.create(**params)
account = client.beta.organization.service_accounts.retrieve(service_account_id)
account = client.beta.organization.service_accounts.update(service_account_id, **params)
page = client.beta.organization.service_accounts.list(**params)
account = client.beta.organization.service_accounts.archive(service_account_id)
```